Agent Skills, the MCP connector and programmatic tool calling make up the agent infrastructure that Claude lacks on Amazon Bedrock's `bedrock-runtime` endpoint. Claude Managed Agents is unsupported there too. Ordinary tool use is a separate matter: it does work on this endpoint, including the Bash, Computer use, Memory and Text editor tools.